**Four mistaken beliefs about Claude Fable 5.2 agents**

*"A blank screen means the model wrote nothing."* Claude Fable 5.2 returns the updates it writes between tool calls as progress-update `thinking` blocks, whose text is empty while `thinking.display` stays at its default, `"omitted"`. A client that shows only `text` blocks can therefore seem mute. Choose `"summarized"` for the updates plus summarized reasoning, or `"updates"` (beta, `thinking-display-updates-2026-08-18` header) for a short summary of each update, and render the non-empty `thinking` blocks.

*"A scope rule keeps an owner from refactoring."* Suppose a prompt says "No drive-by refactors, renames or cleanups" and later says "You are the owner and long-term maintainer of this codebase, and its design is up to you." In Anthropic's testing, Claude Fable 5.2 still consolidated duplicated code in more than half of such runs. For user-owned code that should barely change, delete the ownership sentence.

*"A persistence prompt forbids questions."* Anthropic's "Finishing work" system prompt text, which discourages early stopping, says: "While status notes are welcome, as is clarifying with the user on open decisions, carry on with work that does not depend on the user's answer without unnecessary stops." It redirects the model to the next part of the task when it catches itself offering to wait, and it closes with "This does not override the need for confirmation on risky or destructive actions."

*"A broad approval rule costs nothing, and 'go' is enough."* On Anthropic's simulated tasks with nobody present to approve, listing "sending messages to people outside this conversation" as needing approval led Claude Fable 5.2 to hold back about half of its routine requests to colleagues and other teams. List the specific actions you want double-checked, and approve by naming the action: "Yes, run the migration on the staging database."